**The Tools of a Claude Managed Agent**

Claude Managed Agents is Anthropic's hosted agent harness: the developer defines an agent, and Anthropic runs the agent loop, tool execution and a sandboxed Linux container. An agent's tools come from three places: a prebuilt toolset, custom tools and MCP servers.

The prebuilt toolset is switched on with one entry:

```json
{"type":"agent_toolset_20260401"}
```

It holds eight tools, each enabled by default: `bash`, `read`, `write`, `edit`, `glob`, `grep`, `web_fetch` and `web_search`. When a tool returns more than 100,000 characters, roughly 25k tokens, the output is written automatically to a file in the sandbox, with a truncated preview.

The set can be narrowed from either end. To remove one tool, list it as `configs:[{"name":"web_fetch","enabled":false}]`. To permit only chosen tools, set `default_config:{"enabled":false}` and mark each wanted tool `enabled:true` in `configs[]`.

The two web tools have their own limits. Each one's `configs` entry accepts `allowed_domains` or `blocked_domains`, never both, with 1–64 plain hostnames whose subdomains are covered. A blocked `web_fetch` produces the error result `url_not_allowed`, whereas `web_search` leaves disallowed results out. The entries also take `max_content_tokens` for `web_fetch` and `user_location` for `web_search`. Neither the environment's networking configuration nor the Console's org-level web settings govern these tools.

A custom tool, declared as `{"type":"custom", name, description, input_schema}`, is run by the client. The agent emits `agent.custom_tool_use`, the session idles with `requires_action`, and after running the tool the client replies with `user.custom_tool_result` carrying the `custom_tool_use_id`. MCP tools arrive through `{"type":"mcp_toolset","mcp_server_name":"…"}`, which points at an entry in the agent's `mcp_servers`.